**What auto mode reviews in Claude Code: changes in version 2.1.271**

Auto mode is the Claude Code permission mode in which a safety classifier reviews actions. Version 2.1.271, released September 14, 2026, changed what gets reviewed and when.

Network access became a property of the individual command. In auto mode with sandboxing, the Bash, PowerShell and Monitor tools gained a per-command `allowed_domains`. The hosts that a command needed were reviewed together with the command and opened for that command alone, and any other host was refused. A host opened for one download was therefore not open for the next command on the strength of that review.

Inline shell commands moved away from the classifier. A skill or slash command can contain shell commands marked with `!`. In auto mode, the release made these follow default-mode permission rules. When no rule decided such a command, it ran as a reviewed tool call.

Subagent results were reviewed at a different point. Before this version, a subagent's last message was reviewed after the fact. Version 2.1.271 had the subagent report back to its caller through a dedicated hand-back call, and the safety classifier reviewed that call.

One related addition, which the release did not tie to auto mode, concerned the instructions that a subagent starts with. The `omitClaudeMd` option, accepted in agent frontmatter and in `--agents` JSON, let custom and plugin subagents run without the user, project and local CLAUDE.md files. Managed policy files were the exception: they still loaded for a subagent that used the option.